**Which surfaces appear in artifact analytics**

Only surfaces that create artifacts show up when an organization's artifact activity is filtered or grouped by surface in the Claude API. Chat appears as `chat`, Claude Code as `claude_code`, Cowork as `cowork`, and Chat and Cowork unified as `chat_cowork_unified`. Filtering on the unified value works only where Chat and Cowork unified is available. These four strings are the values of the `product` dimension on Get Artifact Activity, `/v1/organizations/analytics/artifacts`.